A request such as "Extract the text from this PDF and summarize it" can match the description of an installed Agent Skill, a directory of instructions and resources available to Claude on Claude Platform. Before that match, the Skill's instructions take up no room in the context window, since only its name and description are present. After it, Claude issues a bash command to read the instructions from the filesystem. The file it opens is the Skill's `SKILL.md`.